**Q: I wrote a bot that bumps every Anthropic tool `type` to the highest date it can find, like a dependency updater. Any reason not to?**

Yes: on the Claude API a later `_YYYYMMDD` suffix doesn't always mean "replacement". Versions of a tool relate in one of five ways:

- **Capability-keyed:** old and new are both current, as with web search.
- **Model-keyed:** the target model decides, as with the text editor.
- **Variant:** the regex and BM25 tool search types are different algorithms.
- **Legacy:** `code_execution_20250522` supports only Python.
- **Successor:** `computer_toolset_20260801` follows the beta computer use versions.

A blind bump could pair `text_editor_20250728` with a model earlier than Claude 4. New versions appear when behavior, schema or model support changes, and older ones remain available so existing integrations keep working.